**Q: I'm a bench biologist and I keep hearing Claude can help with single cell data. What does the 10x Genomics integration actually do?**

It lets you create and manage single cell genomics analysis workflows by talking to Claude. The 10x Genomics integration turns single cell and spatial analysis into a conversational workflow, so you describe what you want and work through it in chat. Biologists can use it to analyze their own sequencing data, and core labs can use it to batch process samples quickly. You'll need the Claude Desktop App, because the integration is delivered as a desktop extension there, and a 10x Cloud Analysis account to authenticate with.